**Test plan: the refusal paths of a Claude Managed Agents client**

A client for Claude Managed Agents (beta, header `anthropic-beta: managed-agents-2026-04-01`) needs tests for the requests that the API does not accept. An *agent* is a saved configuration, and a *session* is created from one. The five cases below cover UpdateAgent (`POST /v1/agents/{agent_id}`) and UpdateSession (`POST /v1/sessions/{session_id}`).

| # | Setup | Request | Expected result |
| --- | --- | --- | --- |
| 1 | An existing agent | UpdateAgent with a `version` that does not match | HTTP 409 |
| 2 | Any existing session | UpdateSession containing `vault_ids` | Rejected |
| 3 | A session with some list cost consumed | UpdateSession with a `budget` cap equal to or below that cost | Not allowed |
| 4 | A session with no `budget` | UpdateSession that sets one | Not allowed |
| 5 | A session that is not `idle` | UpdateSession changing `agent.tools` or `agent.mcp_servers` | Not allowed |

**Notes for the test author**

Case 1 fires only when the request carries `version` (1 or higher), since that field switches on the optimistic concurrency check.

Case 2 reflects a create-only field. The matching positive test passes `vault_ids` to CreateSession (`POST /v1/sessions`).

Case 3 needs two positive twins, one raising the cap and one lowering it to a value that still exceeds the consumed list cost. Amounts are in cents, so a fixture of "500" is a $5 cap.

Case 4 needs two fixtures: a session created without a budget, and a session whose budget was removed with `null`. Neither can gain a budget afterwards.

Case 5 passes once the session is `idle`. The change is a session-local override, and edits to the saved agent go through UpdateAgent.